Rows for the tokens underlying a DeFi position take the place of the NFT token that stands for the position, so symbols such as `UNI-V4-POS`, `UNI-V3-POS`, `STEER`, `SLP`, `SAB-LOCKUP` and `RCL` are left out of the regular balance comparison. This filtering is done by tres-asset-balance-validation, the skill in the TRES Finance plugin for Claude Code that validates TRES wallet balances against DeBank.